`server-to-server-oauth-starter-api`, `server-to-server-oauth-token` and `server-to-server-python-sample` are Zoom's three official samples for Server-to-Server (S2S) OAuth. The first is an S2S OAuth starter API, the second is a utility for generating S2S tokens, and the third is an S2S OAuth sample in Python. The Zoom plugin in Anthropic's knowledge-work-plugins repository lists them in its REST API group of official Zoom repositories.